# Memo to finance: why the Claude Sonnet 4.5 forecast needs rebuilding

**Subject:** Moving our support assistant's Messages API traffic to Claude Sonnet 5.6

The price per token of Claude Sonnet 5.6 is lower than that of Claude Sonnet 4.5, but multiplying last quarter's token counts by the new price would give a wrong forecast. The counts themselves change.

**Text is counted differently.** A tokenizer splits text into billable tokens. The one in Claude Sonnet 5.6 yields about 30 percent more tokens for identical text than Claude Sonnet 4.5 does, and the real figure depends on the content. A transcript that measured 10,000 tokens would land near 13,000. Engineering will also revisit `max_tokens`, since the same reply takes up more of it.

**Per-request overhead may shift.** The API can add a different number of tokens for our system prompt and tool definitions. We will therefore compare reported usage on a few whole requests rather than rely on the 30 percent estimate alone.

**Long chats carry more input.** Claude Sonnet 5.6 offers a larger context window and output limit than Claude Sonnet 4.5. It also keeps thinking from earlier turns in context, and that thinking is billed as input. Our longest support threads can therefore cost more.

**More prompts qualify for caching.** Prompt caching requires a minimum prompt length. That minimum is 512 tokens on Claude Sonnet 5.6, against 1,024 on Claude Sonnet 4.5. A prompt that counts 700 tokens meets the new threshold, and a prompt of that count fell short of the old one. The price of a cache read differs by model, so the forecast must use the rate for Claude Sonnet 5.6.